**Which Claude models did StudyFetch upgrade to, and did students notice a difference?**

Anthropic's case study on StudyFetch, an AI learning platform for students, names two upgrades. After moving to Claude 3 Haiku, the StudyFetch team saw a significant increase in user satisfaction, with higher satisfaction ratings taken as the sign of better response quality. Claude 3.5 Sonnet brought improvements that the case study calls even more dramatic. CEO and co-founder Esan Durrani described the team's trial of that model: "When we tested Claude 3.5 Sonnet, it was immediately clear—this was the most accurate model we'd ever seen." That accuracy judgment is Durrani's own, based on StudyFetch's testing at the time.